# Troubleshooting: an MCP server assumes more sampling support than the client declared

**Applies to:** servers on Model Context Protocol version 2026-07-28 that read the client's `ClientCapabilities` object, in which a client lists what it supports.

**Symptom:** Your server saw `sampling` in the client's capabilities and began sending the `tools`, `toolChoice` or `includeContext` parameters, but the client never announced support for them.

**Cause:** The presence of `sampling` says that the client supports sampling from an LLM. An empty object is only the minimum baseline. Tool use and context inclusion are declared separately, through two optional sub-fields.

| Client declaration | What it announces |
|---|---|
| `{ "sampling": {} }` | Minimum baseline sampling |
| `{ "sampling": { "tools": {} } }` | Tool use through `tools` and `toolChoice` |
| `{ "sampling": { "context": {} } }` | Context inclusion through `includeContext` (deprecated) |

**Fix:**

1. Look for `sampling.tools` before relying on `tools` or `toolChoice`.
2. Look for `sampling.context` before asking for context inclusion. When that sub-field is absent, a server SHOULD only send `includeContext: "none"` or leave the parameter out.

**Related check:** Root listing is announced by a separate field. A client that supports listing roots includes `roots`, at minimum as `{ "roots": {} }`, and a `sampling` declaration says nothing about it.

**Deprecation status:** SEP-2577 deprecated both `sampling` and `roots` as of protocol version 2026-07-28. Deprecation has not removed them: each stays in the specification for at least twelve months, so a client that declares either field is still using a capability that the schema defines.